"Be thoughtful." "Use good judgment." "Consider the guest's needs." Lines like these now surround the few precise rules in the prompt of a Claude-powered hotel front-desk assistant, each left over from some earlier tuning round.

This sediment is a known hazard of eval hill-climbing, the repeated cycle of editing a Claude app and re-running a fixed eval. Prompts tuned over many rounds collect vague, unfalsifiable advice, meaning advice that no output could be shown to violate. It does harm in two ways: it costs tokens, and it dilutes the instructions that matter, such as the assistant's rule about checkout times.

The remedy is a de-fluff pass in every round. Alongside each round's change, the developer rereads the prompt and strips out the vague advice. Running the pass per round keeps the fluff from accumulating in the first place.